**What is the Atlan plugin I saw in the Claude plugin marketplace?**

Atlan is a data catalog plugin for Claude Code. Once installed, it connects Claude Code to your own Atlan data catalog, and you can then search, explore, govern and manage your data assets by writing requests in natural language. A request such as "Search for all tables related to customer revenue" is typed straight into Claude Code, and the plugin's tools carry it to the catalog. The plugin is listed in the Claude plugin marketplace under the name Atlan, and it runs on the Atlan MCP server.